**Q: We only let PR Steward work for a handful of named developers. Now we're adding Renovate to `bot_authors`. Is there anything else to update?**

Yes, the bot has to join that list of names too. On the **Claude Ship** page in your Claude organization settings, find **Runs for** under the **Steward** switch. This setting controls which authors Claude Code's PR Steward works for. If it's **Listed users only**, add the bot's login to the listed users.

The format differs between the two places. In **Runs for** you enter the login itself, `renovate[bot]`, while `bot_authors` in `.claude/skills/steward/SKILL.md` uses `"bot:renovate"`. This step requires the Owner role or the Claude Ship Admin permission, so ask someone who has one if you don't.